A freelancer building a remote audition tool for a theater company needs a camera picker, a mirrored preview, a spotlight on the performer and still snapshots. He also wants to hide options that are not supported.

These are video functions on `Stream` in the Zoom Video SDK for Web, reached with `client.getMediaStream()`. The Zoom plugin's navigation guide lists `startVideo(options?)`, `stopVideo()`, `switchCamera(cameraId)`, `getCameraList()`, `getActiveCamera()`, `updateVirtualBackgroundImage(img)`, `mirrorVideo(enable)`, `spotlightVideo(userId)` and `screenshotVideo(userId?)`, which returns `Promise<Blob>`.

The capability checks are on the same object. `isSupportHDVideo()`, `isSupportMultipleVideos()` and `isSupportVirtualBackground()` return booleans, `getVideoMaxQuality()` returns a `VideoQuality`, and `getMaxRenderableVideos()` returns a number.

```js
const stream = client.getMediaStream();
if (stream.isSupportVirtualBackground()) {
  stream.updateVirtualBackgroundImage(img);
}
stream.spotlightVideo(userId);
```